**Does Anthropic publish opinion pieces from people at companies using Claude, or only product docs?**

It does, in Perspectives, a resource collection on claude.com at claude.com/resources/perspectives. The collection describes itself as "Ideas and points of view on where AI is headed, from builders and leaders thinking through what comes next." Contributors include outside leaders: Salesforce's Meir Amiel on why safeguards belong in architecture (Dec 18, 2026), KPMG's Todd Lohr on adopting frontier AI while building safeguards (Nov 23, 2026), and Uber's CISO Philip Martin on monitoring and observability for AI agents (Oct 13, 2026). Builder-focused articles appear too, such as "Building agents: When to fold subagents into your main agent loop" (Oct 22, 2026). Many entries carry a product tag such as Claude Enterprise, Claude Platform or Claude Code.